**Q: Claude Messages API, link to an image instead of encoding it. Possible?**

Yes, since February 27, 2025. That day Anthropic added URL source blocks to the Messages API. A URL source block lets a request reference a file directly through its URL, which removed the need to base64-encode it first. The change covered two kinds of content: images and PDFs. So a product photo or a PDF report that already lives at a URL could be pointed to from the request, without your code converting it into a base64 string.